Midway through moving from one accounting package to another, a dental supplier has both connected and fears her customers' unpaid invoices will be counted twice. The cash-flow-snapshot skill in Anthropic's small-business plugin has a rule for this: "read both, total from one." Claude asks which ledger is the source of record and names it in the output. Every total, meaning the opening balance, accounts receivable (AR) and accounts payable (AP), is then taken from that ledger. The second one is read only for detail it uniquely holds. The same figure is never summed across two ledgers. If she names Xero as her source of record while QuickBooks is still connected, her opening balance, AR and AP totals all come from Xero.